Firmware contributors on a drone project want their coding agent to remember an indentation rule for now, then have the rule shelved in an archive folder once the style guide changes. The maintainer needs a short script covering both steps.

On Claude Managed Agents the rule belongs in a memory store, a public-beta collection of text files that persists across sessions (`agent-memory-2026-07-22`). `memories.create` returns the new memory, and its ID is what `memories.update` needs in order to move it. In Python:

```python
mem = client.beta.memory_stores.memories.create(
    store.id,
    path="/preferences/formatting.md",
    content="Always use tabs, not spaces.",
)

client.beta.memory_stores.memories.update(
    mem.id,
    memory_store_id=store.id,
    path="/archive/2026_q1_formatting.md",  # rename
)
```

The second call passes only a new `path`, so it is a rename. Either step returns `409` (`memory_path_conflict_error`) if its target path is already occupied.